# Two records, two kinds of gap

An organization's Security posture attestations can be observed in two places in the Claude Compliance API. The endpoint reports current results and keeps no history. The Activity Feed reports changes, but it can deliver them late and does not record every one: an attestation may be older than the feed's first activity for its control, and in rare cases a change has no activity. Either source can therefore hold something the other misses. Comparing them once a day shows what a SIEM (security information and event management) store lacks and which differences deserve a person's attention. Integrations that report only current results do not need it.

**The response has an attestation.** If nothing is stored for the control, or everything stored predates `attested_at`, the verdict is Look into and the placeholder rules apply. A placeholder stands in for what one source lacks and is kept apart from stored activities. If instead an `attested`, `changed`, `renewed`, or `cleared` activity is newer than `attested_at`, look for another activity from almost the same time. With one, the result is Expected, because near-simultaneous changes can be stored in either order. Without one, it is a Look into that calls for contacting Anthropic support once.

**The store has an attestation, and the response shows `null`.** For a newest `attested`, `changed`, or `renewed` activity:

- `accepted_risk` against `status` `passed`, `matches_profile`, or `exceeds_baseline` is Expected; store a placeholder.
- `completed` is Expected, with nothing to compare, when `status` is neither `not_attested` nor `failed` with a `null` `current_value`. The exception is the separate case in which a failing check may be displayed as Passed.
- When no earlier decision-table row fits, the attestation was most likely cleared. This Look into gets a placeholder and one review flag.